Advice that is readable today may not stay readable, since an advisor model's policy can change without any API change. In Claude Managed Agents (beta), where an advisor guides the primary thread (not on Amazon Bedrock), its thinking never reaches the client in any case, and its advice arrives either as text or as a placeholder. The placeholder travels one way only, so including it in an event you send earns a 400 validation error. Parsers need a branch for each of the two block types, `text` and `redacted`.